`description`, a grouping of the legacy `GET /v1/organizations/cost_report` in the Claude Admin API, does not carry over to `/v1/organizations/analytics/cost`. The newer endpoint, part of the beta Usage and Cost Analytics API, offers two splits that its `/usage` sibling lacks: `cost_type` and `token_type`. They sit outside the limit of five `group_by[]` dimensions, so a migrated query can group by five dimensions and still apply these splits.